**Trace file format in `/claude-api hillclimb`**

A trace file records one eval conversation in the claude-api skill's hill-climbing loop, and its correct form is a JSON list of turns, each with a `role` and a `content`:

```json
[
  {"role": "...", "content": "..."},
  {"role": "...", "content": "..."}
]
```

The full viewer, `build-report.mjs`, renders a well-formed transcript as distinct turn cards. When a transcript shows up as a single text blob, the trace has a format problem. With the lite report, opening a linked trace file confirms the shape directly.